**Writing the prerequisites part of our onboarding README for a Claude integration. What install command and minimum versions should I put down?**

The package is the Anthropic TypeScript SDK, which gives TypeScript and JavaScript code access to the Claude API. One command installs it:

```bash
npm install @anthropic-ai/sdk
```

For the version list, these are the supported minimums:

- TypeScript >= 5.0
- Node.js 20 LTS or later
- Deno v1.28.0 or higher
- Bun 1.0 or later

The Node.js line carries a condition worth copying into the README. Only non-EOL versions count, meaning releases that haven't reached end of life. A Node.js release numbered above 20 that has gone EOL is not a supported runtime for the SDK.